`ANTHROPIC_AUTH_TOKEN`, like `ANTHROPIC_API_KEY`, ranks above profiles chosen implicitly or through the environment in the Claude Platform `ant` CLI. With either variable set, API requests use the credential it holds, ahead of both the active profile (the one used when a command names none) and a profile named by `ANTHROPIC_PROFILE`. The CLI does not do this silently: `ant` prints a note on stderr saying so.